**Worked example: tuning an agent from Claude for Financial Services to one firm**

Suppose a banking team wants the Pitch Agent from Anthropic's anthropics/financial-services repository to work the way the team does. The repository presents its agents and plugins as reference templates that improve when tuned, and the whole repository is file-based, written in markdown and JSON with no build step.

**Find the agent.** An agent is a self-contained plugin that owns a workflow end to end, made of a system prompt plus the skills it uses. Agents sit in `plugins/agent-plugins/<slug>/`, so this one is in `plugins/agent-plugins/pitch-agent/`. Claude Cowork and the Managed Agent wrapper both reference this directory.

**Adjust its scope.** The team edits `agents/<slug>.md` to match how it actually runs the workflow.

**Add firm context.** Terminology, processes and formatting standards go into skill files. Skills are the domain expertise, conventions and step-by-step methods that Claude draws on automatically when relevant. They exist in two places: each is authored once under `plugins/vertical-plugins/<vertical>/skills/`, and the agent holds a synced copy of the ones it needs under `plugins/agent-plugins/<slug>/skills/`.

**Bring the house templates.** The `/ppt-template` command teaches Claude the firm's branded PowerPoint layouts.

**Swap the data connectors.** The team points `.mcp.json` at its own data providers and internal systems.

**Cover a missing workflow.** For work that the repository does not include, the team copies the existing structure and builds its own.

After tuning, the agent still drafts work product for review by a qualified professional, and every output is staged for human sign-off.